**Two engineers talk through where Managed Agents resources should be defined**

Priya was adding Claude Managed Agents (beta) to a C# tool that runs on a schedule, and she asked Tomas whether each run should begin by creating its agent.

Tomas said no. An agent is persistent, he explained: it is created one time, and from then on code refers to it by its ID. A scheduled run needs the ID and nothing more.

She asked where the definition should live if the scheduled code didn't hold it. His answer was the recommended route: write the agent and its environment as files, commit them to version control, and sync them using `ant apply`, a command of the Anthropic CLI.

Priya pointed out that her deployment pipeline could run only .NET code for now. In that case, Tomas said, creating the resources in C# is acceptable, provided it happens in a setup step that saves the resulting IDs. He sketched the environment half:

```csharp
using Anthropic.Models.Beta.Environments;

var environment = await client.Beta.Environments.Create(new()
{
    Name = "my-dev-env",
    Config = new BetaCloudConfigParams { Networking = new BetaLimitedNetworkParams() },
});
// Store environment.ID for later runs.
```

She noticed that nothing beyond limited networking was configured and asked whether she should fill in `AllowPackageManagers` in case it came up. Tomas advised leaving it alone. That setting, along with `AllowedHosts` and `AllowMcpServers`, is for jobs that actually need it, and hers only edited text. They agreed the setup program would also create the agent, record `agent.ID` next to `environment.ID`, and stay out of the scheduled path.